A university IT director feels fairly safe. Her admin servers sit on unusual ports, logins are throttled, and staff confirm sign-ins with a text message. She asks whether these obstacles still count for much.

Under the heading "Design for breach," Anthropic's guidance "Preparing your security program for AI-accelerated offense" says attackers will try to get a foothold somewhere, and defenders need to limit what can be reached from it. Her measures work through friction: they make an attack tedious without forming a hard barrier. Anthropic lists extra pivot hops, rate limits, non-standard ports, and SMS-based multi-factor authentication (MFA) as examples, and calls them much less effective against an adversary that can grind through tedious steps.

Anthropic favors controls that hold even when the attacker has unlimited patience: hardware-bound credentials, expiring tokens, and network paths that do not exist, as opposed to paths that are merely inconvenient.